A teacher receiving tiered lesson materials from Claude should get a plain-language account of what was made, links showing where each piece is, a note that printing is possible after exporting to PDF, and an invitation to request changes. Discussion of tools or formats is left out of that message. This handover is prescribed by `k12-lesson-differentiation`, an agent skill included with Claude for Teachers and published in the GitHub repository anthropics/k12-teacher-skills.